To shrink a conversation yet retain a recent turn's thinking on Claude Fable 5.1, summarize only the older messages, place the summary first, and count what the next response dropped. This Python SDK code assumes `history` has two turns produced with identical model, system prompt, beta headers and thinking settings. The argument that requests the summary is `compaction` (beta), and the count comes from `input_transformations`.

```python
MODEL = "claude-fable-5-1"
BETAS = ["compact-2026-09-04", "thinking-binding-controls-2026-08-01"]
SYSTEM = "You help plan a product launch. Keep answers short."
THINKING = {
    "type": "adaptive",
    "block_binding": {"prefix_mismatch_behavior": "error"},
}

summary = client.beta.messages.create(
    model=MODEL, max_tokens=16000, system=SYSTEM, betas=BETAS,
    thinking=THINKING, messages=history[:2],
    compaction={"type": "summarize"},
)
if summary.stop_reason == "compaction":
    history = [
        {"role": "assistant", "content": summary.content},
        *history[2:],
        {"role": "user", "content": "What should happen next?"},
    ]
    response = client.beta.messages.create(
        model=MODEL, max_tokens=8192, system=SYSTEM, betas=BETAS,
        thinking=THINKING, messages=history,
    )
    print(len(response.input_transformations or []))
```